Payroll, the wiki and two small tool servers share one internal network at a boat-rental marketplace. Claude needs only the two tool servers, but the containers linking it in can currently talk to every machine there.

An MCP tunnel on Claude Platform (research preview) can be fenced in at two levels.

The first is the proxy's `upstream.allowed_ips` setting, its primary defense against SSRF (server-side request forgery). The developer sets it to the smallest CIDR ranges that still cover the MCP servers, which here means ranges around those two machines and not the whole network.

The second level is the network itself. The proxy and cloudflared should be able to reach only the destinations listed in the MCP tunnel network requirements. On Kubernetes the developer enforces this with NetworkPolicy; on a Docker Compose deployment, host firewall rules do the job.